Does removing a project also remove each of its remote sessions? Not always. For a project in the new projects experience of claude.ai, remote sessions are part of what gets deleted, but some of them can be left behind even though the project no longer exists. The caveat belongs to Delete project, the Compliance API endpoint that Claude Enterprise organizations call with a Compliance Access Key holding the `delete:compliance_user_data` scope.